**Q: The performance-report skill in Anthropic's Marketing plugin has both a trends section and an insights section. What's the difference? They sound like the same thing to me.**

They cover different material in the skill, which is part of the knowledge-work-plugins repository. Trend Analysis follows performance over the period, week-over-week or month-over-month. It notes inflection points and what caused them, seasonal or cyclical patterns, and how results compare to benchmarks or targets. Insights and Observations looks for patterns that are not obvious from the metrics alone. It also covers audience behavior, content or creative themes that resonated, and external factors that may have influenced performance, such as seasonality, news and competitive moves.